December 10, 2026 is the date on which Anthropic revised its safety write-up for the Claude Duet agent. By then the product had left research preview and had gained features such as letting the user take control of its browser. The revision covers those additions and brings the descriptions of approvals, sign-in and payments up to date. The original version had appeared on October 23, 2026, when Claude Duet launched in research preview, under the title "Claude Duet safety, privacy, and security".